On a Monday morning, the engineering lead at a travel-booking startup wants to know what the company's AI agent did over the weekend: which conversations it had and what problems were recorded. He would like to ask in his editor instead of opening another application.

His team uses Raindrop to monitor the agent, and Raindrop's MCP server, a tool server that connects to a coding assistant, covers this. Raindrop says the server lets users query five kinds of data directly: events, signals, issues, conversations, and memory.

With Raindrop added from the Claude marketplace, he asks his coding assistant about the weekend's issues and conversations, and the assistant queries them from his Raindrop org. The same route works for events, signals, and memory.